For work involving files, a Claude plugin that builds websites and web apps lists `read_file`, `write_file`, `edit_file`, `upload_file`, `delete_file` and `list_files`. Media is covered by one further tool, `list_media`. All seven names appear in the tool list of Macaly Cloud, as shown on that plugin's page in the Claude marketplace, where 20 tools are named in total.